**Q: One place says Claude Sonnet 4.6 outputs 128K tokens and another says 300K. Which number is wrong?**

Neither is, because they describe different APIs. The 128K figure is the max output on the synchronous Messages API, the ordinary request-and-response way of calling Claude Sonnet 4.6. The 300K figure applies to the Message Batches API, and only when you send this beta header:

```
output-300k-2026-03-24
```

Two conditions have to hold for the higher ceiling: the request goes through Message Batches, and it includes the header. The 300K limit is a beta capability. If your code calls `claude-sonnet-4-6` synchronously, plan around 128K output tokens. If a single response may need more than that, move the work to a batch with the header set.